`client.beta.environments.work.stop(work_id, environment_id=)` stops a work item in a Claude Managed Agents self-hosted environment and returns `work.state`. A work item is the unit that a worker claims from the environment's queue. REST exposes the operation as `POST /v1/environments/{id}/work/{work_id}/stop`, and the CLI as `ant beta:environments:work stop`. It is a beta control-plane call using `x-api-key` and the `managed-agents-2026-04-01` header. In Python, with `work_id` already set:

```python
import anthropic

client = anthropic.Anthropic()
client.beta.environments.work.stop(work_id, environment_id="env_...")
```